Eleven versus seventeen is the gap in model counts for effort, the thoroughness-versus-tokens control, between the two APIs on Amazon Bedrock. Managed Agents has the longer list. The shorter one names Claude Haiku 5.5, Claude Sonnet 5 and 5.5, Claude Opus 4.7, 4.8, 5 and 5.5, Claude Mythos 5 and 5.1, and Claude Fable 5 and 5.1, and it applies to the Messages API on Amazon Bedrock.